**Q: I remember Code Mode in Claude Code refusing to start because I had a mod installed that hooks tool calls. I still have to get rid of the mod first, don't I?**

No, that restriction was lifted. Claude Code 2.1.327 changed Code Mode so that it no longer refuses to start when an installed mod hooks tool calls. The refusal you remember was the earlier behavior.

Administrators retain control, though. An administrator can still keep Code Mode off in managed settings. If Code Mode stays off for you on 2.1.327, managed settings are one possible cause, while a mod that hooks tool calls is no longer a reason for it to refuse to start.